Under `compaction.summary_triggers`, self-hosted Claude Managed Agents takes a list of model IDs, each paired with a token count. You need it when upgrading from 0.17.0 or earlier if your model gateway, proxy, or inference provider refuses compaction requests. Give every model a count equal to 60% of its context window. As an arithmetic example, a context window of 200,000 tokens would call for 120,000. Without these entries, long sessions fail on such a setup.